**Refreshing a Claude Code marketplace without losing its plugins**

Someone who wants fresh content from a plugin marketplace in Claude Code should not remove it and add it back. Dropping the final declaration of a marketplace wipes its cache, uninstalls all the plugins that came from it, and, where possible, erases their saved options, secrets and data. That cleanup is triggered by `claude plugin marketplace remove` when no other settings scope still declares the marketplace. The command that refreshes a marketplace and leaves its plugins installed is `claude plugin marketplace update`.

```bash
claude plugin marketplace update [name] [options]
```